**Giving Claude web, shell and computer tools through Google Cloud**

For web access from a Google Cloud project, Claude can be given the web search tool and the web fetch tool, both with dynamic filtering, alongside web domain restrictions. For other work there are the bash tool, text editor tool, code execution tool, computer use tool, browser use tool, memory tool and tool search tool. Beta status applies to the memory tool helpers, the advisor tool, and the SDK toolsets for browser and computer use. The offering that provides this set is Claude Models on Google Cloud (Anthropic managed), where Anthropic runs the Claude API.